In a Claude API agent, adaptive thinking has three practical effects on models that support it. Thinking depth is determined by Claude for each request. Thinking is interleaved between tool calls automatically. And the developer has no token budget to tune. The request setting is:

```
thinking: {type: "adaptive"}
```

All three effects come from that one parameter.